**Which endpoint lists an organization's MCP tunnels?**

Seeing every MCP tunnel that an organization has is the job of the Admin API's List Tunnels call, `GET /v1/organizations/tunnels`. A developer who finds that path in older code should know that Anthropic has marked it deprecated and will remove it after a migration window. The path that supersedes it is `/v1/tunnels`, which belongs to the Claude API rather than the Admin API, and it is the one intended for new integrations.